During code review of a travel-itinerary app, a reviewer notices that the hand-written token check for Claude account logins goes along with whatever algorithm the token's header declares.

Manual verification for Sign in with Claude, a Beta Service, is stricter. The ID token's header names its signing algorithm in `alg`, and the app checks that this value is the **ID token signing algorithm** shown on the app's **Settings** tab in the Claude Console. Any other value is rejected. If the itinerary app's setting is ES256, a token declaring RS256 is refused.

One exception applies. During an algorithm switch in the Console, which takes effect within 2 minutes, a token might use either algorithm, so the app accepts both ES256 and RS256. After the `alg` check, it selects the key whose `kid` and `alg` match the header and verifies the signature.